Only the workspace behind a plant-identification app should be able to use the company's AWS KMS key, and the developer wants the exact JSON rather than a hand-built guess.

Anthropic's customer-managed encryption key (CMEK) setup allows every workspace in the organization. This statement replaces `AllowAnthropicCMEKCrypto` and limits the key to listed workspaces:

```json
{
  "Sid": "AllowAnthropicCMEKCrypto",
  "Effect": "Allow",
  "Principal": {
    "AWS": "arn:aws:iam::915198916910:role/anthropic-cmek-client-us"
  },
  "Action": ["kms:Encrypt", "kms:Decrypt"],
  "Resource": "*",
  "Condition": {
    "StringEquals": {
      "kms:EncryptionContext:anthropic:org_uuid": ["<ORGANIZATION_UUID>"]
    },
    "StringEqualsIfExists": {
      "kms:EncryptionContext:anthropic:compartment_uuid": ["<COMPARTMENT_UUID>"]
    }
  }
}
```

`<ORGANIZATION_UUID>` becomes the Anthropic organization ID. `<COMPARTMENT_UUID>` becomes the workspace's compartment ID, shown on the Claude Console's Data retention page, with one entry for every workspace that uses the key. An ID must be added before the key is attached to that workspace, and a key that already protects data needs one more statement.